**How do I tell which batch results are unfinished?**

*Claude Message Batch ended, Resumable Messages on, results say `succeeded`. So nothing paused, right?*

A `succeeded` result can still be a paused turn. With Resumable Messages (beta, header `resumption-2026-10-08`), go through each `succeeded` result once the batch has ended and inspect its message's `stop_details` for a `resumption` object. When that object is present and its `type` is `available`, the request paused, and the `token` field holds the resumption token, the value you send back to continue the turn.

Casing differs by SDK language. Java and PHP use `stopDetails`, while C# and Go use `StopDetails`, `Resumption` and `Token`.